**Letting Claude keep reasoning while a chart is on screen**

So that Claude doesn't have to wait on a user who has nothing to click, an MCP app tool that merely shows information should return a text summary alongside its display widget, both in one result. Charts and previews are the typical cases: they present data and should finish without requiring any user action. This is the design note "Don't block on widget results for read-only tools" from Anthropic's build-mcp-app skill, which covers adding interactive UI to MCP servers and ships in the mcp-server-dev plugin.